**I'm new to Claude plugins and just came across What If the Tactician Built This. What do I actually get inside it, and what is it for?**

The plugin, made by Lex from SigmaStudioz and listed in the Claude marketplace, includes a single skill. That skill is named `what-if-the-tactician-built-this`, which is the plugin's title written in lowercase with hyphens. Its stated use is negotiation strategy, and the skill's description attaches two conditions to that use. The first is that a counterparty, meaning the person or organization on the other side, can respond. The second is that a deadline constrains the next move. A negotiation with both features is the case the skill is meant for.